**We dedupe webhooks by event `id`, yet one Enterprise Frontier Safeguards approval triggered our handler more than once. Another event changed nothing at all. Is this a bug?**

Both behaviors are expected on Claude Platform. A single Enterprise Frontier Safeguards (EFS) change might produce several `user_profile.program_status_updated` events, and their top-level `id` values differ, so deduplicating on `id` won't collapse them. An event might also show up when `programs.efs` on the user profile (`Programs.Efs` in C# and Go) looks the same as before.

A handler copes with both by retrieving the profile named in `data.user_profile_id`, comparing `programs.efs` with the last value it stored, and acting only on a difference.